**Q: Do I need separate bookkeeping for old and live events when resuming a Claude Managed Agents session with the PHP SDK?**

One array does the job. Key `$seenEventIds` by `$event->id`, fill it from the history, and keep using it while tailing. With `$stream` already opened through `streamStream()`:

```php
$seenEventIds = [];
foreach ($client->beta->sessions->events->list($session->id)->pagingEachItem() as $event) {
    $seenEventIds[$event->id] = true;
}

foreach ($stream as $event) {
    if (isset($seenEventIds[$event->id])) {
        continue;
    }
    $seenEventIds[$event->id] = true;
    // handle the event
}
```

The first loop records every past event. The second skips any ID that is already set and records each new ID before handling its event. While reading the history, also answer any tool call with permission `ask` that has no confirmation and no result.